The general counsel of a fitness app thinks the musician whose complaint removed a workout video would happily accept a fee and a credit. She would rather talk than fight. Respond mode of the takedown skill (`/ip-legal:takedown --respond`), in the ip-legal plugin of Anthropic's claude-for-legal repository, calls this Option C: engage the sender directly. It fits when there is room for a business resolution, such as a license, credit, or takedown of a narrower portion. The content stays down during the conversation. Settlement-communication hygiene matters under FRE 408 or its equivalent, and the skill notes that protection comes from substance and context, not from labeling. The next step is an outreach letter to the sender, and the skill says not to send the §512(g)(3) counter-notice while discussions are live.